Buying directly from Anthropic was the route that qualified for the 40% government discount on Claude as of October 27, 2026. Purchases through cloud providers were to follow, and Anthropic said the discount would apply to them in the coming months. These terms belonged to the new agreement with the General Services Administration (GSA) that Anthropic announced that day.